**Limiting Claude to two skills**

If a Claude Agent SDK session discovers several skills but Claude should invoke only the ones called `pdf` and `docx` in the main conversation, name those two in a list. The list belongs in the `skills` option given to `query()`. In TypeScript it reads:

```typescript
const options = { skills: ["pdf", "docx"] };
```

The Python SDK takes it through `ClaudeAgentOptions`:

```python
options = ClaudeAgentOptions(skills=["pdf", "docx"])
```